**Claude's first look at memory when nothing is saved**

Before any memory file exists, Claude's opening `view` of `/memories` through the Claude API memory tool is a normal request and should not be treated as an error. A listing with the usual header and a single line, giving the size and path of the empty directory, answers it. The Python and TypeScript SDKs ship an implementation that responds this way, having created the memory root ahead of Claude's first call: `BetaLocalFilesystemMemoryTool`.